**Decision guide: which ngrok plugin request fits the problem?**

The ngrok plugin in the Claude marketplace comes with a list of things that a user can ask Claude to do. Each situation below is matched to a request from ngrok's listing.

**An app should be open only to certain people or addresses.** Ask for Google or Microsoft login in front of it, or for an IP allowlist (a list of permitted IP addresses). The listing offers both for any app.

**A webhook or an n8n workflow needs an address on the public internet.** Have Claude give it a stable free public URL.

**There are two services and only one domain.** Request that both be routed on that single domain.

**Something is breaking and the cause is unclear.** Ask to see exactly which request failed and why it did.

**The device or API you need is in a customer's network.** Connecting to devices or APIs in customer networks is among the listed requests.

**You run a model locally and also use a frontier model.** The matching request is to route AI prompts between local LLMs (large language models) and frontier models.

**You want prompts to have a fallback model.** Ask Claude to fail over prompts between frontier and open weight models.

The first three cases concern how a service is exposed, the next two concern diagnosis and reach, and the last two concern traffic to AI models.